The Compliance API, when turned on for an Enterprise plan, lets an organization retrieve its members' Claude Science chats. Claude Science is Claude's beta toolset for scientific research, and its chats come through the same chat endpoints as other chats in Claude. An export that pulls only sessions from the standalone Claude Science desktop app, which has closed, needs the chat endpoints added so that it also includes Claude Science chats from Claude. Chat messages leave some content out, and Cowork sessions are retrieved as session transcripts.